**The overall sequence for a Claude batch job in Ruby**

*Before I write anything, can someone sketch the big picture? I have a pile of prompts for the Claude API and I don't know which Ruby calls come in what order.*

A Message Batch, which submits a list of requests together, takes three steps in the Claude Ruby SDK: create it, poll until it has ended, then read the entries.

```ruby
# 1. Submit
batch = client.messages.batches.create(requests: requests)

# 2. Wait
sleep 60 until client.messages.batches.retrieve(batch.id).processing_status == :ended

# 3. Read
client.messages.batches.results_streaming(batch.id).each do |entry|
  puts entry.custom_id
end
```

Here `requests` is your array of hashes, each with a `custom_id` and `params`. The status is the Symbol `:ended`, never the String `"ended"`. Store `batch.id`, because a batch can take up to 24 hours.